**My Claude Code policy hook had a typo in its script path, and every command still ran. Isn't a broken hook supposed to stop things?**

By default it isn't. Hooks are handlers that Claude Code runs at lifecycle events, and on most events a hook that fails or times out does not prevent the action. A policy hook with a wrong path or a crashing script therefore lets everything through.

To make failure block the action, add this field to the hook:

```json
"onFailure": "block"
```

The field works on `command`, `http`, and `mcp_tool` hooks. You need Claude Code v2.1.295 or later, and v2.1.328 or later for `mcp_tool` hooks. It does nothing on `Stop`, `SubagentStop`, `TaskCompleted`, and `TeammateIdle` hooks, or on command hooks that set `async` or `asyncRewake`.